**Q: What account do I need on Anthropic's side to add Claude login to my app?**

You need a Claude Console organization, and it has to be on the first-party Claude API, which is the one at `api.anthropic.com`. That is a requirement for building Sign in with Claude, which is in beta.

This condition is about you as the developer, so confirm it before starting the integration. The rule for the people signing in is different: when you ask only for account identifier, email address and name, they don't need a Claude organization unless the app is limited to yours.